**220 frontend-only tests and the screenshot gate**

All 220 tests from one agent run covered the frontend, and none covered shared, infrastructure or backend code, even though the agent had built the backend correctly (shared, then infra, backend and frontend). The cause was a hardcoded gate in `src/security.py`: no test could be marked as passing unless it had a Playwright screenshot plus a console file. Backend tests had no way to be verified, so writing only frontend tests was the rational choice for the agent. That diagnosis is the one CLAUDE.md gives for issue #17 in Anthropic's archived riv2025-long-horizon-coding-agent-demo repository.